**Deciding when to stop reading events**

A client loop for Claude Managed Agents with async tools, the setting that lets calls run while the agent continues, needs a rule for finishing. Going idle isn't enough, because an idle whose `stop_reason.type` equals `"requires_action"` means that reading must continue. Any other stop reason closes the turn, and so does termination of the session. To detect an early stop such as a refusal, check whether the idle carries `stop_details` and read `stop_details.type`. The two events involved are named `session.status_idle` and `session.status_terminated`.